# Myth and fact: what stays fixed behind a Claude model ID

**Myth: `claude-sonnet-4-6` follows whichever Sonnet release is newest or best.**
This belief is common and wrong. For the Claude 4.6 generation and later, the ID without a date is the canonical ID of that release, and it maps to one fixed snapshot of the model. A request that names `claude-sonnet-4-6` on the Claude API reaches that snapshot for as long as the ID exists.

**Myth: every ID without a date works the same way.**
Two kinds of string share that shape on the Claude API. `claude-haiku-4-5` is a convenience alias, a short name available for Claude 4.5 models, and it points to the most recent dated snapshot for its minor version. `claude-sonnet-4-6` points to nothing else, because it is the snapshot.

**Myth: improvements to a model arrive under the ID already in use.**
Anthropic does not change the weights or configuration of an existing model ID. An updated version ships with a new ID, so adopting it means editing the ID in the request.

**Myth: a dateless ID lasts as long as its model family.**
Deprecation and retirement are scheduled per ID. A dateless ID such as `claude-opus-4-7` has its own schedule, distinct from that of `claude-opus-4-8`, and the same holds for a dated ID such as `claude-haiku-4-5-20251001`.

**Myth: pinning an ID freezes everything that handles a request.**
The weights are what the ID fixes. The serving infrastructure, meaning the components that surround the model, can change over time. It includes the request router, the safety classifiers and the sampling logic.